**Q: Can I restrict which plugin catalogs my team's Claude Code pulls from?**

Yes. The catalogs you mean are called marketplaces, and Claude Code installs plugins from them. With managed settings, an administrator can put marketplace sources on an allowlist or a blocklist for the organization. A source is the place a marketplace was added from, such as a GitHub repository or a directory. To see the sources already added on a machine, run this in a shell:

```bash
claude plugin marketplace list
```

Approving a marketplace source doesn't tell you what each plugin in it does. A plugin can run code with the user's privileges, so review plugins before installing them, whichever marketplace they come from.